**A typo in `grant_type` got me a reply from `auth.claude.com` with no normal OAuth error in it. What's the fallback logic?**

The Claude Platform OAuth (beta) pushed authorization request and token endpoints can answer in another format, possibly not JSON. That happens on rate limiting, an outage, an unknown `grant_type`, or a parameter that's too long.

When a response has no string `error`, apply the first rule that fits:

1. On a refresh, whatever the status, follow the separate refresh-failure handling.
2. `501`: Anthropic has turned the endpoint off. Don't retry.
3. `429` or `5xx`: retry with backoff.
4. Any other status: treat it as a fault in the request.

Order matters, because `501` is also a `5xx` and must be caught first.